**What happens to the first summary when a second compaction runs? Do I end up juggling two?**

The new compaction block takes in the old one. In the Claude API's compaction beta (header `compact-2026-09-04`), a repeat compaction produces a block that covers the earlier summary plus every message following it in that compaction request. Turns you leave out of the request become kept turns of the new block, meaning they are sent after it. If those turns contain thinking blocks, check which models did the compacting. A turn's thinking stays valid through two compactions only when both ran on a model with preserved thinking, one that checks earlier thinking against the conversation that produced it. Sending both to the conversation's model, such as `claude-fable-5-2`, is one way to satisfy this.